# Glossary: easily forgotten names in Create a Message Batch

Create a Message Batch is the `POST /v1/messages/batches` endpoint of the Message Batches API. Each request in the batch has a `params` object with Messages API creation parameters. All entries below are optional.

## Headers

**`anthropic-version`, `anthropic-user-profile-id`, `anthropic-workspace-id`**: These are the three optional headers of the endpoint, and each one takes a string.

## Fields of `params`

**`cache_control`**: At the top level of `params`, this field places a cache_control marker automatically. The marker goes on the last cacheable block in the request.

**`container`**: This field carries a container identifier, for reuse across requests.

**`metadata`**: This object describes metadata about the request.

**`output_config`**: Configuration options for the model's output live here, and the output format is one example.

**`stream`**: This boolean Messages API parameter determines whether the response is streamed incrementally using server-sent events. A value of `true` makes SDKs return a raw event stream.

## Related SDK method

**`messages.stream()`**: In the TypeScript, Python and Ruby SDKs, this method is the recommended way to stream. It sets the `stream` parameter for you and accumulates the streamed events into the final message.

## Telling them apart

Two of these fields may look similar because both appear in discussions of repeated work, yet they address different things. The `cache_control` field marks a block of the request for caching, whereas `container` identifies a container to reuse. In the same way, `output_config` concerns what the model produces, whereas `metadata` concerns the request itself.